**I've been poking at the Claude Tunnels API and wanted to view a tunnel's token. Since I'm only reading it, that's a GET request, right?**

It is a POST. The research-preview Tunnels API has two endpoints for a tunnel's token, and both use POST. Reveal Tunnel Token is `POST /v1/tunnels/{tunnel_id}/reveal_token`, and Rotate Tunnel Token is `POST /v1/tunnels/{tunnel_id}/rotate_token`. Each takes the tunnel's ID in the path. As with the rest of the Tunnels API, both need the `anthropic-beta: mcp-tunnels-2026-06-22` header, and they may change without a deprecation period.

```
POST /v1/tunnels/{tunnel_id}/reveal_token
POST /v1/tunnels/{tunnel_id}/rotate_token
```